As of 2026-11-11, the three Model Context Protocol (MCP) tool result work items stood at different stages, and every target date was still to be confirmed. Audience had no confirmed status. Stability was marked "Problem statement seeking feedback", while shape had reached "Problem statement approved". These statuses appeared in the first charter of the MCP Core Primitives Working Group, issued that day.